A cluster engineer supports a group whose GPU work all goes through a job scheduler, and she wants to know which parts of a binder validation run will hit the queue and where files will land. The binder-gauntlet skill in Anthropic's anthropics/life-sciences repository answers both. Claude writes into a working folder in the user's directory, for example `gauntlet/<target>/` with one sub-folder per round, and never into the skill's own folder. Where GPU work is dispatched as Kubernetes or Slurm jobs rather than run in the session, every structure-prediction run in Part A, the binding validation, goes out as a batch job the way the session submits other GPU work. That covers complex re-predictions, monomer refolds, co-folds and the controls. Part B (developability), the superpositions and the write-up stay in the session.